The `permissions:` block of a GitHub Actions workflow file is where `id-token: write` goes when the workflow uses Workload Identity Federation (WIF) to reach the Claude API. GitHub issues identity tokens only to jobs that explicitly request them, and WIF begins with such a token. The block can apply to the whole workflow or to a single job. Adding it requires a repository in which you can edit workflow files and grant that permission.

```yaml
permissions:
  id-token: write
  contents: read
```